**Lab exercise: complete the Message Batch result handler**

Claude's Message Batches API processes Messages API requests asynchronously and reports one result per request. The handler below, written for the Anthropic Python SDK, has five gaps. `client` is an `anthropic.Anthropic()` instance and `message_batch` is a batch that has finished.

```python
for result in client.messages.batches.results(message_batch.id):
    match ___1___:
        case "succeeded":
            msg = ___2___
            text = next((b.text for b in msg.content if b.type == "text"), "")
        case "errored":
            api_error = ___3___
            if api_error.type == ___4___:
                print("Fix the request, then retry")
            else:
                print("Retry")
        case "canceled":
            print("Canceled")
        case ___5___:
            print("Resubmit")
```

**Solutions**

1. `result.result.type`. This string names the outcome, and it is always one of four values: `"succeeded"`, `"errored"`, `"canceled"` or `"expired"`.
2. `result.result.message`. A succeeded result carries a message. The following line picks the first content block whose type is `"text"` and falls back to an empty string when there is none.
3. `result.result.error.error`. The repetition is correct: the attribute `error` is written twice to reach the object whose `type` is tested.
4. `"invalid_request_error"`. This type marks a validation error, so the request has to be corrected before another attempt. Any other error type falls into the `else` branch, where it is treated as a server error that is safe to retry.
5. `"expired"`. A request with this outcome needs to be resubmitted.

**Follow-up question.** The lab machine runs Python 3.9. Will the completed handler work there?

It will not, since `match/case` requires Python 3.10 or later. On earlier versions, write the same four branches as an `if/elif` chain that compares `result.result.type` with each string.